`client.messages().batches()` is the namespace of the Anthropic Java SDK that provides support for Batch processing, also called message batches, on the Claude API. It is reached from an `AnthropicClient` by calling `messages()` first and `batches()` second, so batches are nested under messages.

```java
AnthropicClient client = AnthropicOkHttpClient.fromEnv();

var batches = client.messages().batches();
```

The variable `batches` holds the entry point for batch operations.